**`ant apply` in the Archil EDGAR demo**

`ant apply`, a command of the `ant` CLI, builds the resources of the Archil EDGAR demo (anthropics/claude-quickstarts) from two files. The agent comes from `agents/edgar-analyst.md`, whose frontmatter holds the configuration and whose prose is the system prompt describing the SEC data tables. The environment comes from `environments/self-hosted.yaml`. The command shows its plan first and creates both resources once you approve. The agent file pins the toolset that `ant beta:worker run` serves:

```yaml
tools: [{type: agent_toolset_20260401}]
```